At a fintech startup, API keys are produced on demand by a script. The engineer who set this up wanted Claude Code to pick up fresh keys during long sessions, and she had heard that delegated tasks had gained new abilities around the same time.

Claude Code 0.2.74 added support for refreshing dynamically generated API keys through `apiKeyHelper`, with a 5 minute TTL (time to live, the period after which the key is refreshed). She supplies her key generation through `apiKeyHelper`, and keys refresh on that five-minute window. The other change in 0.2.74 concerns the Task tool: from that version it can perform writes and run bash commands.